**Q: My marketing return looks almost too good to be true. Does Anthropic's Small Business plugin describe any way to spot a ratio built on the wrong revenue?**

It does. The plugin's chain-seams guide (`shared/chain-seams.md`) gives a tell for a mismatched base, meaning a rate calculated from revenue that the channel could never have reached. The sign is a ratio that comes out an order of magnitude better than the industry could plausibly achieve. When that happens, the figures that went into the ratio should be checked before it is reported. In the guide's example, a campaign with a real 4.7× return shows 194× because whole-company QuickBooks revenue was used in place of the Shopify online revenue that the ads could reach.